On Monday a coworking-space booking API happily accepted signed tokens from one customer's Claude agents. On Tuesday a second customer connected through Claude Tag, and every request was refused. The developer suspects a regression in the verifier.

Nothing is broken. The verifier was written for workload authorization grants, the short-lived JWTs that identify an agent in Claude Managed Agents and its organization (a beta feature, available by request). Those checks apply to Claude Managed Agents only. Tokens from Claude Tag have a different format and do not pass them, so an authorization server built for Managed Agents grants turns them away.

Supporting the second customer is a separate piece of work. Anthropic's guide "Connect an authorization server" explains how to accept Claude Tag tokens: https://claude.com/docs/claude-tag/admins/federated-access/authorization-server.